**Large-PDF tips in "PDF Processing Advanced Reference"**

"PDF Processing Advanced Reference", the pdf skill's reference file in the research agent of Anthropic's claude-agent-sdk-demos repository, opens its performance optimization tips with three recommendations for large PDFs. The first is to use streaming approaches instead of loading the entire PDF in memory. The second is to split large files with the command `qpdf --split-pages`. The third is to process pages individually with pypdfium2, a Python binding for Chromium's PDFium library.